**Troubleshooting: compromised MCP tunnel on Kubernetes (Claude Enterprise)**

**There are no instructions for my deployment tool.** Installs made with Argo CD or `kubectl apply`, Kustomize included, use the Helm instructions wherever the tool has none of its own.

**The commands match no pods.** Compare the install name. Helm commands assume `mcp-tunnel` and `values.yaml`. An install with another name uses that name in place of `mcp-tunnel` throughout its steps and commands.

**I need logs from previous containers.** This loop collects both sets, with `--previous` set to `false` and then `true`:

```bash
for p in false true; do
  (umask 077; kubectl logs -n mcp-tunnel -l app.kubernetes.io/instance=mcp-tunnel --previous=$p \
    --all-containers --prefix --timestamps --tail=-1 --ignore-errors --request-timeout=20s >> ~/tunnel-logs.txt)
done
```

**How do I stop an Argo CD or `kubectl apply` install?** Wait until an Owner has archived the tunnel. On Argo CD, switch off automated sync first. Then run:

```bash
kubectl delete deployment,replicaset -n mcp-tunnel -l app.kubernetes.io/instance=mcp-tunnel --cascade=orphan
kubectl delete pod -n mcp-tunnel --grace-period=1 \
  -l app.kubernetes.io/instance=mcp-tunnel,app.kubernetes.io/component=gateway
kubectl -n mcp-tunnel get pods
```

A Helm install adds `helm uninstall mcp-tunnel -n mcp-tunnel` just before the last line.

**Tunnel pods are still listed.** Run the stop commands again unless the leftovers are among these:

- `mcp-tunnel-setup` pods left by a failed setup Job, which can remain until you delete the stored credentials
- Finished pods of the `mcp-tunnel-cert-renew` CronJob, when Argo CD manages the install